**Terse version: given a Claude Managed Agents tool call, how does a TypeScript client choose between prompting, running and doing nothing?**

Anthropic's reference loop takes the tracked state, falling back to the call's `evaluated_permission`:

```typescript
function nextStep(call: ToolCall) {
  const state = states.get(call.id) ?? call.evaluated_permission;
  if (state === "ask") return confirm;
  if (call.type !== "agent.custom_tool_use" || state === "deny" || state === "closed") return;
  if (state === "allow") return run;
  return () => Promise.reject(new Error(`Not running ${call.id}: its permission is ${state}`));
}
```

`"ask"` leads to `confirm`, which prompts the user, for any call type. `"allow"` leads to `run`, which executes the tool, only for `agent.custom_tool_use`. Built-in and MCP calls get no other step, and neither do denied or closed calls. A custom call with any other value is never run; its step rejects with an error.